**Briefing: how configuration and jurisdiction shape a privacy triage**

*Subject:* the use-case-triage skill in the privacy-legal plugin, Anthropic's anthropics/claude-for-legal repository.

*Governing file.* Triage starts from `~/.claude/plugins/config/claude-for-legal/privacy-legal/CLAUDE.md`, which the skill tells Claude to read every time. Three things in it are treated as authoritative: the trigger criteria for a privacy impact assessment (PIA), the regulatory footprint, and the privacy policy commitments. In the skill's words, "Generic privacy law reasoning is not a substitute for what this company has actually committed to."

*Jurisdiction warning.* The skill assumes the jurisdictional scope given in that configuration. Privacy rules, assessment triggers and lawful bases differ materially among GDPR, state consumer privacy laws and sectoral law. A classification therefore may not apply as written when the processing activity, the controller or the affected data subjects fall under another jurisdiction.

*Regime-mandated assessments.* One of the four classifications, DPIA MANDATORY, means that a regime requires a data protection impact assessment. Claude is directed to research that regime's trigger and cite primary sources. The skill calls this a harder bar, with the data protection officer (DPO) or general counsel (GC) likely to be involved.

*Unconfigured profiles.* A missing file, or one that contains `[PLACEHOLDER]`, leads to a choice between two options. The first is the 2-minute `/privacy-legal:cold-start-interview`, which configures the practice profile. The second is to say "provisional", which runs triage on generic defaults of US jurisdiction, middle risk appetite, lawyer role and no playbook. Each output of a provisional run is tagged `[PROVISIONAL — configure your profile for tailored output]`.